Before each release, the CI job of a transcription-cleanup service runs a terminal command that prints the Claude models visible with a certain beta turned on. The job's image now ships version 2.0.0 of `ant`, the Claude Platform command-line tool, and that step needs rewriting.

Version 2.0.0 is the first `ant` release to use Claude API version `2026-10-21`. In it, the `ant models` commands no longer take `--beta`, the flag that sends a beta header. The `ant beta:models` commands accept the flag, so only the command name changes:

```bash
# Before
ant models list --beta "$BETA"

# After
ant beta:models list --beta "$BETA"
```

If the image installs the CLI with `go install`, the path must be `github.com/anthropics/anthropic-cli/v2/cmd/ant@latest`. The path without `/v2` keeps installing the latest v1 release, with no error or warning.